A freelance developer is building an assistant that writes monthly reports for a cycling shop. The owner wants one web page with several interactive charts between the paragraphs, and the developer needs instructions that tell the assistant how to combine them in a single file.

The Claude Cookbook data analyst agent, built on Claude Managed Agents with the model `claude-sonnet-5-5`, puts a pattern for this in its system prompt. Each chart is its own plotly `go.Figure()`, each figure is embedded with `fig.to_html(include_plotlyjs=False, full_html=False)`, and plotly is loaded from the CDN once in `<head>`. The prompt text, passed as `system` to the Python call `client.beta.agents.create`, reads:

```
## Charts
- Build each chart as its own `go.Figure()`, embed with
  `fig.to_html(include_plotlyjs=False, full_html=False)`, and load plotly
  from the CDN once in <head>.
- Always set `marker_color` and `template='simple_white'`.
```

The developer can copy these lines into the shop assistant's system prompt.